A database administrator named Tomasz plans to reboot a server tonight, and he wants to quiet that one machine in Datadog until the work is finished. The Datadog REST API calls this muting a host. The endpoint reference in the `datadog-api` skill of Anthropic's claude-tag-plugins repository gives the call as `POST /api/v1/host/{name}/mute`, where `{name}` is the host's name.

```
POST /api/v1/host/{name}/mute
Content-Type: application/json

{"end":<unix_s>,"message":"..."}
```

The `end` field takes a time in Unix seconds, the unit that Datadog's v1 endpoints generally want, so Tomasz should not send milliseconds there. The `message` field carries his text. When he wants to reverse the mute, he sends `POST /api/v1/host/{name}/unmute`. Like the other requests in the reference, these carry the `DD-API-KEY` header, and nearly all endpoints also require `DD-APPLICATION-KEY`.